If the hash at a request's `cache_control` breakpoint matches nothing in the cache, the Claude Messages API can still get a read from an earlier position. It tries the block before the breakpoint, then the one before that, comparing each position's prefix hash with stored entries. What it seeks is an earlier request's write; text that has merely stayed the same, with no write at that position, gives no hit and is not cached by the search. Claude prompt caching calls this walk the lookback.